Mei runs engineering for a small ticketing company whose storefront backend is written in Ruby and whose newer services are written in Go. She wants both to answer customer questions with Claude on Google Cloud's Vertex AI, and she has penciled in a separate Python service just to make the calls. That extra service is not needed for language support. Anthropic provides official SDKs (software development kits) for Python, TypeScript, Go, and Ruby, so her Ruby server can use the Ruby SDK and her Go server can use the Go SDK to communicate with Vertex. Google's official Vertex SDKs are an alternative. In each case the SDK belongs on a server that Mei's team controls and secures, because the requests need secret credentials that must stay out of client-side code.